`"disabled"` is the `thinking.type` value that turns off thinking on Claude Haiku 5.5 and Claude Opus 5 in the Messages API. With it, Claude doesn't think at any point in the turn, and the response has only text and tool calls. Both models take the value only at `high` effort or lower. In the Anthropic Python SDK:

```python
import anthropic

client = anthropic.Anthropic()

response = client.messages.create(
    model="claude-haiku-5-5",
    max_tokens=1024,
    thinking={"type": "disabled"},
    messages=[{"role": "user", "content": "Label this ticket billing or bug: I was charged twice."}],
)
```